Enterprise systems do not always offer an API, so an agent that depends on one may have nothing to connect to. The alternative taken by Duvo, a startup that automates retail and CPG operations, is to have agents work each system's actual interface. According to Ondrej Romancov, who heads product engineering there, the heterogeneity of enterprise stacks had previously been unsolvable for automation, and the approach became technically possible through Claude's computer use and MCP (Model Context Protocol) integrations.